`add_assistant_message()` is a Python helper in the Claude Academy course on Claude with Amazon Bedrock that adds Claude's response to the message history. In tool use, it is called right after Claude's initial reply, the one asking for a tool. That reply is an assistant message with two pieces: a text part and a `toolUse` part holding the tool request. The helper stores it before any tool results are added, which keeps the conversation history complete for the next request to Claude.